**Q: I use the `ant` CLI to poll a self-hosted Managed Agents environment and launch a sandbox from my hook script. Whose job is it to hand the sandbox its per-session credential?**

Your script's. `ant beta:worker poll --on-work` does not set `ANTHROPIC_WORK_SECRET` for the script it spawns. The CLI delivers the work item as JSON on stdin, and the credential sits in that JSON's `secret` field, so extract it with `jq`:

```bash
work_json="$(cat)"
work_secret="$(printf '%s' "$work_json" | jq -r '.secret // empty')"
# start this session's sandbox with ANTHROPIC_WORK_SECRET set to "$work_secret"
```

Two rules apply to the extracted value. It goes only into the sandbox serving that particular session, and it never appears in a log, so don't echo `work_json` either.